A retired teacher wants to start a vegetable garden and asks a garden shop's assistant, "Where do I even begin?" The job could be organized by season or by bed, and products chosen now might fit the wrong outline.

This is the one case where the `planning-goals` skill in Anthropic's anthropics/commerce-agents shopping agent sends steps without items: the steps themselves are in doubt, because the customer asks where to start or the goal cuts along more than one line. On that framing turn, the `present_plan` tool, which displays a plan, carries the step labels and the budget split but no products. It is the only turn on which it goes out that way. Claude's text asks the single question that would most change the outline, and the items follow next turn. The question is never sent without the plan.